# Design note: who controls Claude Desktop updates

**Question.** Should Claude Desktop update itself, or should IT decide the version?

**Option 1: self-updating.** Provision the app once and leave the policy key `disableAutoUpdates` (Boolean, default false) unset. Use `autoUpdaterEnforcementHours` to decide how long a prepared update may wait before Claude is forcefully restarted to apply it. Values run from 1 to 72, and 72 is the default.

**Option 2: versions managed by MDM.** When the mobile device management (MDM) tool controls versions, set `disableAutoUpdates` to true. System policies like these are available on Team and Enterprise plans.

**Option 3: Organization settings (Enterprise plan, beta).** Both controls are also available there. Turning off "Auto-updates" in Organization settings > Capabilities makes Claude Desktop stop checking for and downloading updates. It does not freeze the version: users can still update from the app menu, and an update that was already downloaded still installs. The setting needs Claude Desktop 4.29.0 or later and follows the account. A matching policy on the computer wins over it even if less strict, and `autoUpdaterEnforcementHours` counts as matching.

**Consequences to plan for.**

- Any policy key at all hides the Release channel setting and puts the device on Stable. A device on Latest holds its current version until a newer Stable version comes out.
- Keys should not be split across places. When an MDM profile contains only app-behavior keys, such as `disableConnectorSignInInApp`, a user's or bootstrap server's value for another such key, like `disableAutoUpdates`, is ignored. Every key in use belongs in the profile.